**Location of `claude_desktop_config.json` by operating system**

`claude_desktop_config.json`, the file that configures Model Context Protocol (MCP) servers for Claude for Desktop, has a different path on each platform. On macOS it is `~/Library/Application Support/Claude/claude_desktop_config.json`. On Linux it is `~/.config/Claude/claude_desktop_config.json`. On Windows, written in PowerShell notation, it is `$env:AppData\Claude\claude_desktop_config.json`. When no file exists at the path, the user creates one there.